The `/customer-research` skill in Anthropic's customer-support plugin supplies a template for team knowledge base entries. The question or topic is the heading, two fields follow, and five sections complete the entry:

```
## [Question/Topic]

**Last Verified:** [date]
**Confidence:** [level]

### Answer
[Clear, direct answer]

### Details
[Supporting detail, context, and nuance]

### Sources
[Where this information came from]

### Related Questions
[Other questions this might help answer]

### Review Notes
[When to re-verify, what might change this answer]
```